Anthropic's orchestration mode example (Claude API, Python SDK, `claude-opus-5-6`) offers the main agent three ways to improve the results of its parallel subagents. Sending a second wave of agents to test the first wave's findings against the underlying material is called adversarial verification. Assigning a single agent to search for anything the others overlooked creates a completeness critic. Issuing separate workflow calls to understand, design, implement and review, and reading each phase's results before the next, is multiphase sequencing. All three appear as quality patterns in the description of `Workflow`, the example's custom fan-out tool.